**How Claude chooses and invokes your function**

When Claude is deciding whether one of your functions in a Claude Agent SDK application suits the task, it reads the text that says what the function does. That text is the custom tool's description. Once it has decided, Claude calls the tool by a unique identifier, which is the tool's name. A weather tool, for example, pairs the description "Get the current temperature at a location" with the name `get_temperature`, in Python (`@tool`) and TypeScript (`tool()`) alike.